After more than 25 years of medical billing spreadsheets, a paralegal at an Ohio personal injury firm had reservations about letting go of the work. "At first, I was hesitant to give up control, but with the way our firm is growing, I just don't have the time I used to," the paralegal said. The tool in question was EvenUp, built on Claude models. In Anthropic's case study, the paralegal credited it with relieving a great deal of stress, speeding cases along, helping the client and supporting the entire firm.